**Asking a question while a call waits for your answer**

You do not have to resolve open calls before writing to a Claude Managed Agents agent whose session has async tools. With the Python SDK:

```python
message = {"type": "user.message", "content": [{"type": "text", "text": "What is left to do?"}]}
client.beta.sessions.events.send(session.id, events=[message])
```

Open calls stay unanswered and uncanceled, apart from after some stops, and a `system.message` may come next in that request. Expect a 400 at the session's budget, when a `user.interrupt` shares the request, or for a `user.define_outcome`. The state in which such a message is accepted is `requires_action`.